**Getting a tracer deep inside the app to time a Claude step**

*My tracer provider is registered globally at startup, far from the code that calls Claude. How do I open my own OpenTelemetry span there, around an Anthropic PHP SDK call?*

Fetch a tracer through the `Globals` class, start a span, and activate it before the SDK call:

```php
use OpenTelemetry\API\Globals;

$tracer = Globals::tracerProvider()->getTracer('my-service');
$span = $tracer->spanBuilder('summarize_issues')->startSpan();
$scope = $span->activate();
```

`'my-service'` names the tracer and `'summarize_issues'` names the span, so substitute names from your application. Starting and activating are separate steps, and `activate()` must come before the Anthropic PHP SDK call so that your span contains the SDK span. Hold on to `$scope`: once the call finishes, a `finally` block runs `$scope->detach()` and then `$span->end()`.